Anthropic's AI-native SDLC playbook (August 21, 2026) names two prerequisites for its CI/CD play: Claude in the PR review loop, and hooks as approval gates. A hook is a script that runs before Claude acts and can allow, ask or block. The infrastructure list has four items: a CI platform with claude-code-action installed or any runner that can call `claude -p`; model access through the API, or Bedrock, Foundry or Vertex where traffic must stay on the organization's cloud agreement; MCP servers for the deployment targets; and a sandbox profile for agent jobs with no standing production credentials.